A release engineer at a streaming service turned on automatic responses from @Claude in a channel that mixes real pages with dozens of deploy notices and minor warnings. He wants Claude's attention on the serious posts and not on every routine notice.

With proactive replies on (the Respond automatically setting), Claude Tag looks at every new post in the channel. That behavior suits a channel where each new message is an alert someone would investigate anyway. It still works in noisier places such as a busy feed of warnings or deploy notices, but Claude should be told what matters. He sends a message stating which types of posts to look into and which to ignore, such as: "@Claude, investigate paging alerts in this channel and ignore deploy notices."